**Finding the right menu entry when signing in**

A contractor named Femi has been handed Google Cloud credentials and told to "use Agent Platform" for Claude Code. He starts the tool, reads the login choices, and sees nothing with that name.

The entry exists under the service's older name. Google Cloud's Agent Platform was formerly Vertex AI, and Claude Code's login prompt still uses that label. Femi starts Claude Code:

```bash
claude
```

At the login prompt he selects **3rd-party platform**, then **Google Vertex AI**, and the login wizard takes him through the rest. His project needs the Agent Platform API enabled and Claude model access requested beforehand. If Femi were already signed in, he would run `/login` inside Claude Code, which opens the same menu.